**The save went through with a different bucket for Transcripts, so we're fine, right?**

Not necessarily. On Claude Platform, a successful save on a workspace's Data retention page doesn't guarantee delivery when **Safety Case and Transcript storage** points to a different bucket than **Sealed Safety Data storage**. That other bucket might receive no Transcripts or Safety Cases at all. For customer-owned storage with Enterprise Frontier Safeguards (EFS, in beta), choose the same bucket under both settings.

There is a check at save time: Anthropic verifies that the selected bucket is set up for Transcripts and Safety Cases. When it refuses the bucket, the entire save stops. Passing that check still doesn't make a split configuration safe, so go back and match the two settings.